**A letter to a colleague who has just inherited our Claude Enterprise automation**

Hello Tomás,

Before you open the scripts, here is some orientation. Anthropic's Admin API is one family of endpoints, and each of them lives below `https://api.anthropic.com/v1/organizations/`. A shared address does not mean shared access. The API serves two kinds of organization, Claude Enterprise (claude.ai) and Claude Console (Claude Platform). Each kind signs its requests with a different Admin API key and reaches a different subset of the endpoints.

We are a Claude Enterprise organization, and most of our scripts deal with people. The user management endpoints let code work with members, invites, groups and group membership, and they let it read custom roles. Of those five resources, a Claude Console organization gets only members and invites.

The restriction runs in the other direction too. You will come across Admin API examples about workspaces, API keys and rate limits. Those endpoints belong to Claude Console organizations, as do the remaining endpoints on the Admin API page that are not marked as shared. A Claude Enterprise organization cannot use them, so please don't build on them.

Custom roles surprise most newcomers. There are exactly three endpoints, they exist for Claude Enterprise alone, and each one is a read:

```
GET /v1/organizations/rbac_roles
GET /v1/organizations/rbac_roles/{rbac_role_id}
GET /v1/organizations/rbac_roles/{rbac_role_id}/permissions
```

The first lists the roles, the second fetches one role, and the third shows the permissions that the role grants. When a manager asks you to edit a role, no script can do it. The change is made in claude.ai organization settings at https://claude.ai/admin-settings.

Call me if anything is unclear,
Ingrid